**Q: Am I right that the risk register in Anthropic's Operations plugin can mark a risk as accepted, rather than just open or closed?**

Yes. In the risk-assessment skill of the Operations plugin, the risk register is the record kept for each risk, and its Status field takes one of four values: Open, Mitigated, Accepted or Closed. Accepted is one of them, and Mitigated is the other value beyond the open-or-closed pair. Status is one of seven fields, alongside Description, Likelihood, Impact, Risk Level, Mitigation and Owner. The status value Mitigated is separate from the Mitigation field, which records what is being done to reduce a risk's likelihood or impact.